**Worked example: preparing one post with Bluesky Posts Skills**

Suppose an editor is getting an organic Bluesky post ready. It includes an image and will open a short thread. Four skills in Bluesky Posts Skills by Automations.app, a plugin in the Claude marketplace, fit this job. The order below is one reasonable arrangement, guided by the timing that three of the skills' descriptions give.

1. **Settle who is speaking.** `bluesky-account-identity-brief` is meant for use before drafting or reporting. It pins down the correct Bluesky handle, the DID, the account identity, the audience and the brand voice.
2. **Describe the image.** `bluesky-accessible-media` creates human-readable media descriptions and alt text for organic Bluesky posts, and it provides visual-copy QA (quality assurance).
3. **Check what the draft says.** `bluesky-disclosure-and-claims-review` goes through an organic post draft on four points: commercial relationships, evidence-backed claims, privacy and editorial transparency. This review happens before a human publishes.
4. **Check the conversation boundaries.** `bluesky-conversation-boundary-review` examines the proposed audience boundaries for replies, threads and quote posts, again before a human publishes. It keeps currently observed controls separate from preferences.

After these steps the editor has a confirmed account brief, a described image and a draft reviewed in two ways. The final act of publishing belongs to the editor, since both review skills are described as running ahead of a human publishing.